**Simple lookups feel slow on Claude Fable 5.2. Should I word my "don't overthink" instruction more strongly?**

Change the effort level instead. Effort is the parameter that controls thinking depth, and the API default for Claude Fable 5.2 is `high`. At `high` and above, Claude Fable 5.2 thinks before almost every reply. In Anthropic's testing, a prompt line such as "answer directly without deliberating" didn't stop it from thinking at `medium` effort and above. You may be remembering Claude Fable 5.1, which usually follows that kind of line. When easy requests take too long or cost too much on Claude Fable 5.2, send those turns at a lower effort level.